**Q: What's DIBBS, and how does anyone keep up with it?**

DLA DIBBS is the Defense Logistics Agency bid board. In Anthropic's Small Business plugin, the grant-rfp-writer skill's `opportunity_sources.md` reference characterizes it as high volume, with short turnarounds and largely commodity items. The reference calls DIBBS the feed behind a workflow of 50 bids a week in under two hours a day. That pace comes with a condition: in the file's words, "it only works because the filter is brutal and the qualification is fast." Keeping up therefore depends on discarding most postings quickly and deciding fast on the ones that remain.